**Daily plugin adoption without a telemetry stack**

Gabriel runs internal tools at an architecture firm on the Enterprise plan. Developers there use Claude Code and other staff use Cowork. He wants a daily view of which plugins get installed and run, but the firm has no telemetry backend and he doesn't want to build one.

The Analytics API fits because it is served from Anthropic's records and needs no exporter. On the Enterprise plan, he calls:

```text
GET /v1/organizations/analytics/plugins
```

It returns per-plugin, per-day install and invocation counts across Claude Code and Cowork. Gabriel can group the counts by user, RBAC group, or product. Plugin activity that reaches Anthropic without a plugin name appears in one aggregate `third-party` row. The request needs an API key with the `read:analytics` scope.